The Patlytics connector in the Claude marketplace is meant for existing Patlytics users. Each member signs in with their own account using OAuth, so access is tied to an individual login. The results that come back through the connector are scoped to that member's organization, which applies to its five read-only patent and literature tools.